Referencing documents by name is a best practice for asking questions inside a Claude project, a workspace in the Claude apps with its own knowledge base of uploaded files. Mentioning a specific document in the question helps Claude focus its search. An example prompt is: "Based on our Q3 report, what were the top customer concerns?" Naming a file is optional, since Claude can also find relevant parts of uploaded documents without being told where to look.